Which of three labels is the bad one? A developer at a sports league sends team, season and venue labels to a Claude project in a single request. The request fails with `invalid_tag_value`, and nothing in the response points to a particular label.

This is expected with project tags in the Admin API (beta, header `ce-project-tags-2026-10-09`). Errors that carry an `error_code` in `error.details.error_code` state what went wrong but not which tag caused it. The way to find out is to send the tags one at a time and see which request is rejected.

That test changes real data, because each request that the API accepts takes effect. If the team and season tags are accepted and the venue tag fails, the project ends up with only two of the three. The developer should record which requests succeeded, correct the venue value and send it again to complete the set.